**A 33rd GitHub organization on a Claude Tag Bundle**

Your read of a Bundle's repositories shows 31 GitHub organizations, yet adding an entry from one more fails. Hidden access can explain it: a Bundle holds access in at most 32 GitHub organizations and personal accounts, and the count covers access that reads omit, like a disconnected organization. The same counting governs two caps of 5,000 per organization or account, one for individually named write access repositories and one for read-only repositories. In the Claude Tag API (beta, for Claude Enterprise), only updates that add an entry face these caps, and the failure is `400` with `repository_limit_exceeded`.